`mcp_toolset` is the tool type for MCP tools in Claude Managed Agents. It gives an agent the capabilities exposed by connected MCP servers. Anthropic's orchestration layer runs these tools, which sets them apart from custom tools that the developer's application has to execute. Access is granted per server via the toolset.